**"List all videos" and "Upload file for video management"**

"List all videos" is a Zoom Video Management endpoint in the Videos group, and its granular OAuth scopes are `video_mgmt:read:list_videos` and `video_mgmt:read:list_videos:admin`. "Upload file for video management" is the only endpoint in the files group, with the scopes `video_mgmt:write:file` and `video_mgmt:write:file:admin`. Both mappings come from the granular scopes reference in the oauth skill of the partner-built Zoom plugin, published in anthropics/knowledge-work-plugins.